**Total beginner with Claude, and I don't write code. Where do I start on Claude Academy?**

Start with "Claude 101", the Claude Academy course on using Claude for everyday work. It begins with your first conversation and how to prompt effectively, then moves on to projects, artifacts, skills and connected tools. Expect 13 lessons and 1 quiz, for 2.5 hours in total. Be careful not to confuse it with two similarly named courses: "Claude Code 101" is about using Claude Code on a codebase, and "Claude Platform 101" is about building on the Claude Platform from a first API call.